Late on a Friday, a mobile developer named Hana tries to return her Claude Code session to the Default model. The switch is refused with "Can't switch to the default model", followed by `Claude Code couldn't read your organization's managed settings to check which models they allow`. She wonders whether her company has banned the model.

This wording doesn't report a ban. It means that Claude Code couldn't read the managed settings, so it had no way to check which models the organization permits. In that state it refuses the switch to Default, because the alternative would be applying it unchecked. Her session carries on with the model it was already using.

The first step is to restart Claude Code and try `/model default` again. If the same wording keeps coming back, Hana should ask her administrator to check the managed settings.